**Q: Half my team chats from their phones. I was told CMEK on Claude Enterprise only really applies in the desktop app. True?**

That's mistaken. Chats in the unified Claude experience, which brings chat and Cowork together, are encrypted with your customer-managed encryption key (CMEK) in all three places: on the web, in Claude Desktop, and in the mobile apps. A chat on a phone is under the same key as one in Claude Desktop.

The limit to plan for concerns monitoring. OpenTelemetry export from Cowork sessions in the cloud is off in a CMEK organization, and in the unified experience that includes the part of a chat that runs in the cloud. Cloud runs of scheduled tasks aren't exported either.